"Server-side tool" is the Claude API's term for a tool that Anthropic's infrastructure executes, with code execution as one example. The application includes the tool definition in the request and runs nothing client-side. User-defined tools divide the work differently: Claude returns a `tool_use` block that requests the call, and the application has to execute it with the provided input and send the result back.